Allow and block domain entries in a Claude Tag bundle have different defaults for the `match` fields that a request leaves out. An allow entry defaults to the methods `GET`, `HEAD` and `OPTIONS`, port `443`, and every path. A block entry defaults to every method, every port, and every path, although Claude's fetch tool and plain HTTP requests follow the environment's network access instead. The `hosts` field has no default and is always required. These values apply in the Claude Tag API, in beta for the Claude Enterprise plan.